**When Claude calls `wait`, how long should my app sit on it? And what if it calls `wait` plus another tool in one response?**

With async tools on the Claude Messages API, holding means leaving the `wait` call unanswered while slow work runs. Hold only if every call in the response is `wait`. The duration is the smallest of your own maximum and any integer `timeout_seconds` in those calls' input. In Python:

```python
limit = 0
if all(call.name == "wait" for call in calls):
    timeouts = [call.input.get("timeout_seconds") for call in calls]
    limit = min([MAX_WAIT_SECONDS, *(t for t in timeouts if isinstance(t, int))])
```

`calls` holds the response's `tool_use` blocks, and `MAX_WAIT_SECONDS` is your cap, for example 600. For a mixed response the limit stays 0: you don't block, and you only collect calls that have already finished.